The MCP client, part of the Model Context Protocol (MCP), takes care of message exchange and protocol details when an application talks to MCP servers, the components that provide tools. Because the client abstracts away the complexity of server communication, the application does not have to manage it. Developers can concentrate on application logic and still use external tools and data sources.